MCP connector is the name of a beta capability in the Claude API through which Claude calls tools that are hosted on a remote MCP server, directly from a Messages API request. Anthropic makes the MCP connection server-side. Requests go through `client.beta.messages.create(...)` and must carry the beta flag `mcp-client-2025-11-20`.

```python
client.beta.messages.create(
    model="claude-opus-5-6", max_tokens=1024,
    betas=["mcp-client-2025-11-20"],
    mcp_servers=[{"type": "url", "url": "https://example/sse", "name": "example-mcp"}],
    tools=[{"type": "mcp_toolset", "mcp_server_name": "example-mcp"}],
    messages=[...],
)
```

The Python SDK call above passes the flag in the `betas` list.